The SumUp plugin for Claude responds to a request for a SumUp payment integration in three ways, according to its marketplace listing. It identifies the right integration path, it walks the developer through the implementation end-to-end, and it provides endpoint specifications with retry and error handling. A request such as "Add SumUp payment processing to my Node.js backend" is one of the listing's examples.